Members of a farming co-op upload soil-test PDFs full of nutrient tables, plus huge photos of yellowing leaves, and an advice tool passes everything into Claude's context. Cost per question is high.

Files and images get different treatment on the Claude API. For tables and PDFs, the Files API plus code execution reduces context cost, and it suits tasks with something to extract or compute, like averaging nitrogen values across fields. Images should be downscaled to the size the task actually needs, which here means enough detail to see the leaf damage.

Code execution runs in a sandbox, and the sandbox is not always worthwhile. When there is nothing to extract or compute, it only adds tokens. A one-page letter from a seed supplier that a member simply wants reworded would be such a case.